**Briefing: the Render connector in the Claude marketplace**

*What it is.* The Render connector listed in the Claude marketplace is Render's official MCP server, a service that gives AI apps and agents a set of named tools to call. With it, an AI app or agent can create, deploy and manage Render cloud infrastructure from requests written in natural language. The listing's one-line summary reads: "Create, deploy, and manage your Render cloud infrastructure with natural language." A user adds the connector through the "Add to Claude" option on that listing.

*Who runs it.* Render hosts the server itself, at this address:

```
https://mcp.render.com/mcp
```

*How it authenticates.* The server connects over OAuth. A Render API key is the alternative.

*How far it reaches.* Every action is scoped to a workspace that the user chooses. Three tools deal with that choice: `list_workspaces`, `select_workspace` and `get_selected_workspace`. Creating a service, triggering a deploy and reading logs all take place within the chosen workspace.

*How it treats secrets.* The marketplace listing says that the server "is designed to keep secrets like connection strings out of your AI app's context." The context is the material that the AI app holds and reads while it works on a request. The listing words this as a design aim, and it gives connection strings as its example of such a secret.